Before writing any Terraform for Claude Platform on AWS, open the AWS Console and create a workspace if you have none, then confirm that your AWS credentials hold the IAM policy permissions the platform requires. Note the workspace's ID, its region and your AWS account ID. Those values fill `workspace_id`, `aws_region` and `aws_account_id` in the Anthropic provider block, beside `platform = "aws"`. Omitting any of the four isn't allowed. The values shown here are examples, except for `platform`.

```hcl
provider "anthropic" {
  platform       = "aws"
  aws_account_id = "123456789012"
  aws_region     = "us-west-2"
  workspace_id   = "wrkspc_01AbCdEf23GhIj"
}
```